Whatever its type, a knowledge base article should carry the same five parts: title, overview, body, related articles, and metadata. Metadata means category, tags, audience, and last updated date; the overview is 1-2 sentences on coverage and intended reader; the body follows the article type; related articles are links; and the title names the outcome or problem searchably, avoiding internal jargon. Anthropic's customer-support plugin calls these "Universal Article Elements" in its `/kb-article` skill.